A small analytics team runs its database helper as a local process and now wants to host it on the web for colleagues. They fear a rewrite, and a teammate is also sketching a bridge that relays messages between the local and hosted versions.

Both jobs are what SEP-2575 ("Make MCP Stateless", created 2025-06-18, status Final) had in mind when it made the Model Context Protocol (MCP) stateless by default on STDIO and HTTP alike. With the same behavior on each transport, developers can switch a service from one to the other without significant changes to how the application behaves, and proxying between transports is easier to do correctly. The proposal warns that otherwise feature gaps and division between implementations would continue, causing confusion and incompatibility. The team should build to the current MCP specification, since the SEP is a historical record.